A Team plan has to be funded before Claude Tag does anything in Slack channels. The plan has no usage balance until it's funded, and Claude won't respond in channels until then. The required order is to buy credits at `claude.ai/admin-settings/usage` and then set a spend limit, which is the monthly cap on how much of the balance Claude Tag can use.